To retrieve a whole family of standards from the Learning Commons Knowledge Graph in one call, search on the parent's code: `2.OA` yields that standard plus every `2.OA.*` entry under it. To retrieve a single standard, search on a leaf, as with `3.NF.A.1`, which has nothing beneath it to add. Both results come from the same prefix-matching behavior, which the `k12-lesson-plan-creation` skill in anthropics/k12-teacher-skills documents for the call `find_standard_statement(code=<code>, academicSubject="<subject>")`.